**Getting endpoint detection inside the virtual machine on Claude for Government**

Endpoint security software on a device can't see processes in the virtual machine where Claude Desktop runs Chat and Cowork commands. A Claude for Government agency on macOS or Windows, with Claude Desktop 6.6395.1 or later, has a beta option: placing an approved vendor's endpoint detection and response (EDR) sensor in that virtual machine. Before enabling it, note that prompts, files, and Claude's responses can flow to the vendor, unrestricted by Allowed network hosts.